**A long-lived session whose turns all fail after retirement**

A session that outlives its model's retirement date stops completing turns, and updating the agent doesn't rescue it, because a session's model can't be changed once the session exists. Work continues only in a fresh session created from the updated agent. On the event stream of the Claude Managed Agents beta, the failure shows up on every new turn as a `session.error` event whose type is `model_request_failed_error`.